Someone on Tomás's team sent him a zipped Claude Code plugin called `deploy-helper` and asked for feedback. He'd like to try it once without having it appear every time he works.

The `--plugin-dir` flag loads a plugin for a single session. He starts Claude Code from his shell like this:

```bash
claude --plugin-dir ./deploy-helper
```

The path is flexible. It can point to a clone of the plugin's repository, to the unzipped folder, or to the `.zip` file itself, so Tomás doesn't even need to unpack what he received. No marketplace (plugin catalog) is involved.

If he decides to keep it for every session, he can move the plugin directory, including `.claude-plugin/plugin.json`, under `~/.claude/skills/`, which works unless his administrator has blocked skills-directory plugins.